**Questions and answers: fallback credits and `limited` cloud sandboxes**

These answers cover Messages API requests sent by code inside a `limited` cloud sandbox in Claude Managed Agents, which is in beta (header `managed-agents-2026-04-01`). The Claude API restricts some calls from such sandboxes, and redeeming a fallback credit is one of them.

*What does the failure look like?*
The request comes back with status 400. Somewhere in the message is the text `cannot be redeemed from a sandbox with restricted network access; retry without it`. The message includes this phrase and does not necessarily begin with it.

*What are my options?*
There are two. You can relocate the call so that it is made outside the sandbox, or you can send the request again with the credit left off.

*Do I have to write the retry myself?*
Not if the request comes from Claude Code or the Claude Agent SDK. Both resend without the credit on your behalf after this 400.

*Does every request that redeems a credit get the 400?*
No. In best-effort mode the API does not return this error. In that mode, a retry that has no appended assistant message runs at the normal price.

*Can I open up the sandbox's network so that the credit goes through?*
Don't. Switching the environment to `unrestricted` networking means that anything in the sandbox can leave it. Avoid that change for any of the Claude API restriction errors, including one whose message closes by suggesting a sandbox with full or unrestricted network access. Move the call out of the sandbox instead.